The Claude Marketplace accepts listings from companies that build tools, products or services for Claude customers. Anthropic's September 23, 2026 announcement set out three paths, chosen by what a company offers. A builder can create a connector or plugin, a seller of a Claude-powered agent or product can apply to list it, and a consulting or systems integration firm can join the Claude Partner Network.